# Questions and answers: Claude Code in Apple Terminal

**Why do Option+Enter and Option+P do nothing?**
In the Claude Code CLI, Option+Enter inserts a newline and Option+P switches models. On macOS, most terminals do not pass Option along as a modifier by default, so these shortcuts have no effect until you enable that in the terminal.

**What is "Meta"?**
Meta is the historical Unix name for the key now labeled Option or Alt. That is why the terminal setting usually reads "Use Option as Meta Key". In Ghostty, Kitty, and other terminals, the thing to look for is an Option-as-Alt or Option-as-Meta setting in the configuration file.

**Where is the setting in Apple Terminal?**
Go to Settings → Profiles → Keyboard and check "Use Option as Meta Key".

**Can Claude Code turn it on for me?**
Only on macOS 26 and earlier. There, both the `/terminal-setup` command and the terminal setup prompt shown on first run enable it. On later macOS versions, check the box yourself.

**My terminal bell went silent afterward. Why?**
`/terminal-setup` and the first-run terminal setup prompt both turn off the audible bell of your Apple Terminal profile.

**Does that also happen in screen reader mode?**
When Claude Code is in screen reader mode, `/terminal-setup` leaves the bell setting as it is, so the terminal bell stays audible.

**How do I get the bell back after an earlier run disabled it?**
Open Settings → Profiles → Advanced and turn "Audible bell" on again.